Claude Managed Agents on Amazon Bedrock has its own region list, separate from the regions for the Messages API. It is available in 14 AWS regions: `ap-northeast-1`, `ap-northeast-2`, `ap-south-1`, `ap-southeast-1`, `ap-southeast-2`, `ca-central-1`, `eu-central-1`, `eu-north-1`, `eu-west-1`, `eu-west-2`, `sa-east-1`, `us-east-1`, `us-east-2`, and `us-west-2`.